**Acceptance criteria: turning on OpenTelemetry API tracing for a Claude Platform organization**

*Ticket summary.* Send Claude Platform traces to our collector by means of API tracing. This kind of tracing is set up by adding a telemetry destination, either through the Admin API or in the Console. The other kind, SDK tracing, is set up with a language-specific install command and a tracer provider, and it is outside this ticket.

The work is done when each statement below is true.

1. **A destination exists.** It was added in the Console or with the create request of the telemetry destinations API. Every request field is described at `https://platform.claude.com/docs/en/api/beta/organization/telemetry_destinations.md`, a reference that sits under the `api/beta/organization` path of the docs.
2. **The workspaces were chosen on purpose.** Workspace selection is explained at `https://platform.claude.com/docs/en/manage-claude/opentelemetry/api.md`, and the destinations reference has the requests for a destination's workspaces.
3. **The test request was sent.** The destinations API offers five kinds of request: create, list, update, delete and test. The engineer ran the test request against the new destination and attached the result to the ticket.
4. **Two response fields were recorded.** The values of `state` and `delivery_health` from the API's response are pasted into the ticket, with the meaning that the reference gives for each value.
5. **Delivery is understood.** The engineer read the delivery rules, the limits and the delivery errors on the API tracing page and summarized them for the on-call team.
6. **`traceparent` has an owner.** The same API tracing page documents `traceparent` propagation, and the ticket states whether our services will use it.